`new Client()`, called with no arguments, creates the Anthropic PHP SDK's client for the Claude API. The class lives in the `Anthropic` namespace:

```php
use Anthropic\Client;

$client = new Client();
```

No key is passed here because the client finds its credential itself. It reads `ANTHROPIC_API_KEY` from the environment, or uses another configured credential such as an `ant auth login` profile.